Response quality degrades as a Claude conversation gets longer, so fitting inside the context window is not the only reason to shrink the history. Swapping older content for a concise summary holds down the size of the active context, and it also lets a chat or task run on when it nears the context window limit, stretching the effective context length. Claude Platform calls this technique compaction. Its automatic form, triggered by a token count, is the beta feature threshold compaction.